The `zoom-meeting-sdk-windows` skill, from the partner-built Zoom plugin for Claude, describes a universal 3-step pattern that it says every feature of the Zoom Meeting SDK for Windows follows. Step one gets the feature's controller, which is a singleton. Step two implements an event listener. Step three registers the listener and then calls methods. `[Feature]` below is a placeholder for the feature's name.

```cpp
meetingService->Get[Feature]Controller()              // 1. get controller
class MyListener : public I[Feature]Event { ... }     // 2. implement listener
controller->SetEvent(listener)                        // 3. register, then call methods
```